A developer building an accounting assistant wants quick questions answered directly and month-end ledger audits spread across many agents. His workaround is a keyword router that tries to guess which mode each request needs.

Multiagent orchestration in Claude Managed Agents (beta) splits that responsibility differently. The developer decides which approaches are available: subagents (the agent delegates tasks and reads the reports), dynamic workflows (the agent writes a program that runs many agents in the background), and an advisor model consulted for guidance. He can also limit the agent to agents that he lists. The agent then determines when to use what it has been given.

The system prompt is the place to steer that choice. He can tell the agent there when to use a workflow run, one background execution of such a program. An example instruction: "Use a workflow run for month-end audits; answer single-transaction questions yourself."